**Q: What default renewal notice window and uptime threshold does Anthropic's SaaS review skill use? I assume it comes with standard numbers.**

It has none. The saas-msa-review skill in the commercial-legal plugin of anthropics/claude-for-legal ships without defaults for these terms, on the reasoning that the right numbers vary by deal size, vendor leverage and the team's risk tolerance. It instead has Claude look in the team's CLAUDE.md config under `## Playbook`, then the matching side (sales or purchasing), then `SaaS positions`. That is where a team records its positions on six things: auto-renewal notice windows, acceptable price escalators, data export rights, SLA thresholds, subprocessor approval rights and deprecation notice.